**Q: Full model list for programmatic tool calling on the Claude API, please.**

On the Claude API, programmatic tool calling (Claude calling your tools from code in the code execution container) works through the Messages API with these models:

- **Fable:** Claude Fable 5.2, Claude Fable 5.1, Claude Fable 5
- **Mythos:** Claude Mythos 5.2, Claude Mythos 5.1, Claude Mythos 5, Claude Mythos Preview
- **Opus:** Claude Opus 5.6, Claude Opus 5.5, Claude Opus 5, Claude Opus 4.8, Claude Opus 4.7, Claude Opus 4.6, Claude Opus 4.5
- **Sonnet:** Claude Sonnet 5.6, Claude Sonnet 5.5, Claude Sonnet 5, Claude Sonnet 4.6
- **Haiku:** Claude Haiku 5.5

Of the four supported platforms, the Claude API has the longest list. Requests also need the code execution tool at `code_execution_20260120` or later.